`sessions.retrieve(session.id)` is the second call in each connection attempt of the Claude Managed Agents (beta) TypeScript reference custom tool loop, and a `"terminated"` status ends the loop. The stream is opened first, so no event falls between it and the history. State is then cleared and rebuilt from the whole history, and the loop ends at once if the last turn there is over.

```typescript
stream = await sessions.events.stream(session.id);
if ((await sessions.retrieve(session.id)).status === "terminated") break;
seen.clear();
calls.clear();
states.clear();
done = false;
for await (const event of sessions.events.list(session.id)) track(event);
updateTasks();
if (done) break;
```